Scheduled deployments are a Claude Managed Agents feature added on June 9, 2026. A scheduled deployment runs agent sessions on a cron schedule, which is a recurring timetable. Claude Managed Agents handles the scheduling, so the developer does not have to manage a scheduler of their own in order to start those sessions.